Goony, a weekly planner plugin for Claude, builds a plan from a casual description of the week. According to its marketplace listing, the user tells Claude what the week looks like, "the way you'd text a friend." Goony then adds the user's tasks and fixed events and splits big assignments into study sessions. It fits those sessions around classes, work shifts, the gym and plans with friends.